**Key registration in EFS doesn't verify the owner**

Registering a customer's key for Enterprise Frontier Safeguards (EFS) on Claude Platform involves no check by Anthropic of who owns that key. The owner, whoever it is, controls the encryption of the customer's data. Before adding the key, the platform looks at the AWS account, Google Cloud project or Azure tenant contained in the returned values and confirms that it belongs to the customer. Its own records or a contact it already trusts serve as the basis for that confirmation.